Following a model upgrade, the logs of a music-lesson booking agent show 400 errors from the Claude API. The developer wants to know which thinking-related mistakes to check.

There are two, and they differ in certainty. The first is the parameter `budget_tokens`. Claude 4.7 and later models return a 400 error for it. The remedy is adaptive thinking, with effort controlling thinking depth.

The second applies to models with preserved thinking. Editing earlier messages, rebuilding the system prompt or tools, or summarizing earlier turns in place invalidates every later thinking block, the thinking content inside Claude's assistant turns. Such a request can get a 400 error. The remedy is to append each assistant turn exactly as returned, and to use mid-conversation system messages and server-side context management in place of rewriting what came before.